**Q: Letting a coding assistant run SQL on my database makes me nervous. I heard the CockroachDB plugin for Claude Code checks statements before they run. Is that so?**

Yes. The CockroachDB plugin has built-in safety hooks that act at two points. They validate SQL before execution, and they check SQL files after edits. The plugin's marketplace listing gives their purpose as preventing destructive operations and catching anti-patterns. The check before execution is relevant because execute SQL is one of the plugin's three core MCP tools, alongside list schemas and list tables, and the plugin connects Claude Code directly to your CockroachDB clusters.